Students chat with a course-advising bot on Claude Opus 5.5 whose prompt carries the whole university catalog. When one declares a major mid-chat, the bot must follow that department's rules without paying for the catalog afresh.

A mid-conversation system message combined with prompt caching handles this in the Messages API. First, place `cache_control` on the last block that stays identical across requests: the end of the top-level `system` field, the end of the tool definitions, or a stable point in the history. Then append the instruction after the student's turn:

```json
{ "role": "system", "content": "Apply the Biology degree requirements." }
```

Sitting beyond the breakpoint, it leaves the prefix hash untouched and the cache still hits. By the next turn this message, which is not turn-scoped, is stable history. Move the breakpoint past it, or let automatic caching do that, and it is read from cache like any other turn.